Exams are approaching, and a third-year student in an immigration clinic still has two open matters that someone else will take over. He wonders whether he has to wait for his professor to write up the transfer notes, and when that should happen.

In the legal-clinic plugin (Claude for Law School Clinics) from Anthropic's claude-for-legal GitHub repository, one command produces these notes, called handoff memos:

```
/legal-clinic:semester-handoff
```

The professor can run it, and departing students can run it on their own cases, so he can run it for his two matters himself. The timing is about 1–2 weeks before the semester ends. The command outputs per-case memos plus a summary. Like every output of the plugin, these are drafts for student analysis and attorney review. The incoming students then read the memos for the cases they inherit.